Controlling the recording of an engagement in Zoom Contact Center calls for the OAuth scope `contact_center:update:engagement_recording_control:admin`. Seeing which devices a user has takes a read scope, `contact_center:read:user_device:admin`, while command control of a user takes a write scope, `contact_center:write:user_control:admin`. An app that performs all three operations therefore needs three separate scopes. In `granular-scopes.md`, part of the Zoom plugin in anthropics/knowledge-work-plugins, these endpoints together form the Call Control group.